# What a skill author has to declare

Every skill written in the Agent Skills format must say what it is called and describe what it does and when to use it. Those two obligations correspond to the `name` and `description` fields in the YAML frontmatter of `SKILL.md`, and nothing else there is mandatory. Stating a license, listing environment requirements, attaching extra key-value data and pre-approving tools are all left to the author's choice. The optional fields for those four purposes are, in order, `license`, `compatibility`, `metadata` and the experimental `allowed-tools`.